**Q: I heard Dust's agents went from about 4–5 tool calls to 8 or more per run. That must have taken a big engineering effort, right?**

The numbers are right, but that particular gain took no engineering changes. According to Anthropic's case study, Dust, a platform for building AI agents, saw autonomous tool-calling depth rise with Claude from 4–5 steps to 8+ steps per agent run, with no engineering changes needed. Tool-calling depth here means how many tool-calling steps an agent carries out on its own during one run. This result is separate from a change Dust did engineer, which was a redesign of its execution loop to support up to 24 tool calls per run.